**Q: The Group A worksheet from `k12-lesson-differentiation` has no scaffold above Task 3. That's a bug, isn't it? My below-level readers should have support on every task.**

It's intentional. In the ELA worksheets of the `k12-lesson-differentiation` skill, task scaffolds appear only on the Below tier (Group A), with at most one scaffold block directly above a task, and they fade according to rule R7. Task 1's block may combine a primary and a secondary scaffold if the two are genuinely different modes. Task 2 gets one lighter scaffold. Task 3 and later tasks get none, and the worksheet makes no remark on the absence.

The vocabulary glossary and sentence frames are separate and appear on all three tiers.